# Questions and answers: retest, restart or escalate an EFS bucket setup

Customer-owned storage in Enterprise Frontier Safeguards (EFS, in beta) keeps Sealed Safety Data in your Amazon S3 bucket. In the Claude Console, the **Connect storage** dialog gives you a setup file and a command, and **Test setup** checks what you deployed.

**I fixed the problem. How do I rerun the test?**
With the dialog still open, click **Test again**. After closing it, go to **Storage destinations**, click **Finish setup**, and then click **Test setup**. If your fix doesn't clear the failure, tell your Anthropic account team.

**Can Finish setup move me to a different bucket name?**
No. **Finish setup** keeps both the bucket name and the AWS account that you entered. A new name requires starting over with **Connect storage**.

**The failed check begins "Another organization's External Storage", and a different Anthropic organization has used our AWS account. Do we need a new account?**
You can keep the account. Verify that the file you deployed is the one that the dialog gives you for this bucket, then run the test again. If it fails again, use a new bucket name, with a key and roles of its own.

**What if no other organization has ever used the account?**
Go directly to a new bucket name with its own key and roles. If the new bucket fails in the same manner, tell your Anthropic account team.

**I edited the bucket name in the dialog's command, and the test now says "Anthropic could not assume the verify role". What is the fix?**
Report it to your Anthropic account team. The dialog's command is meant to be run exactly as shown, so that the external ID and the role names are right.